An unreadable policy in Claude Code can keep all personal mods from loading. Whether a hook beneath denies the read of managed settings or the checking hook itself fails, a `.catch` leaves the person's module out; only a plugin that uses nothing and lies outside a dev-mods folder still gets through. Two conditions apply: the built-in `sec-default` plugin has to be seated, otherwise mods load as they do without it, and a managed `prependPlugins` list, where defined, has to name it. This fail-closed behaviour belongs to `sec-default`'s `allowManagedModsOnly` option.